Deeper insights and more value from portfolios are the two benefits claimed for one plugin in the Claude marketplace. According to that plugin's listing, users get them by linking their PropertyMe data with Claude. The plugin goes by the name PropertyMe, and the marketplace marks it as Anthropic verified.